The way to confirm that a plugin version's files downloaded completely from the Claude Enterprise Plugins API is to open the `.zip` archive you saved. Two more obvious checks are unavailable. Comparing byte counts fails because the response never says what size the archive is, and relying on the HTTP status fails because a partial transfer from `GET /v1/organizations/plugins/{plugin_id}/versions/{version}/content` can still report `200`.